Pushes to `main` authenticate fine, yet the new environment-gated deployment in the same repository does not. The repository belongs to a concert setlist app whose GitHub Actions jobs call the Claude API with short-lived tokens, and the developer wonders whether a wildcard is the fix.

The cause lies in how Workload Identity Federation (WIF) matches runs. The federation rule, which determines who can authenticate, has `subject_prefix` set to `repo:your-org/your-repo:ref:refs/heads/main`. The trailing segment of the GitHub token's `sub` claim varies by event: it can be `ref:...`, `environment:...` or `pull_request`. A deployment's `sub` ends in `environment:<name>`, so the branch prefix doesn't fit it.

Loosening `subject_prefix` to `repo:your-org/your-repo:*` is appropriate only if the rule must match multiple event types from the same repository. The wildcard should then be paired with a `claims.ref` constraint. In all cases the rule should stay as specific as the workload allows.